**Browser users are asked for a token**

A staffing agency's recruiters work in Word on the web, while head office uses installed Office apps. Ben on the help desk notices that only the recruiters are asked to type a token into the Claude add-in's form.

The agency uses Microsoft sign-in, which connects the Claude for Microsoft 365 add-in to Foundry or a gateway with the work account signed in to Office. It's available only where Office itself signs in for the add-in. Admins managing the add-in from the Enterprise Admin Console shouldn't rely on it in Excel, PowerPoint, or Word on the web, or in Office versions that don't support nested app authentication.

In those places, members enter a gateway token or Foundry key in the form, and it doesn't renew. If the gateway or Foundry resource takes only Microsoft Entra tokens, those members have no lasting way to connect.